"Board Column Customization" is scenario 7 in `prompts/canopy/BUILD_PLAN.md`, the Canopy app specification in the archived anthropics/riv2025-long-horizon-coding-agent-demo repository. Under Project Settings > Workflow, the tester adds a sample column, "QA Testing", between In Review and Done and gives it a WIP (work in progress) limit of 3. Back on the board, clicking the column header allows an inline rename to "QA". The column is then deleted, with its issues moved to Done first, and it must disappear from the board.